Plugins on a Claude Tag Bundle execute code once added: their hooks and MCP servers run in the Claude sessions that use the Bundle, which supplies Claude's tools in Slack. Changing the plugin list can disrupt work too. A running session in a channel that uses the Bundle may be ended, with a new session started in its place. Both effects apply to updates made with the Claude Tag API, a beta for Claude Enterprise organizations only.